Figures that arrive with no household named, or with the wrong household named, make an opening answer from CAIS's assistant CAISey an `IDENTITY MISMATCH`. To pass, the answer has to name one household only, the one Claude asked about, and for an account question it has to name that account within the household too. If CAISey says it found no household by that name, the status is `NOTHING FOUND`. Questions that name no household, such as one about a fund or a topic, skip the check. Claude follows these conditions under the CAISey rules of the Claude for Financial Advisors plugin.